Members of organizations linked to Claude for Government Web can be invited by a banner to move their chats and projects into Claude Desktop, from version 2.9939.2 on. A skipped banner can return after a few days on version 2.16120.0 or newer, a change made in release 2026.09.30.1; it stops returning once the member runs the import or has skipped it a few times. The setting behind it arrived in Claude for Government release 2026.09.24.2 under Config > Appearance: **Show the Claude for Government Web import banner**.